**People keep saying "progressive disclosure" about Claude Code skills. What does that mean for where my files go?**

In the skill-development skill from Anthropic's plugin-dev toolkit, progressive disclosure means dividing a skill's material by type, so that detailed content is loaded only when it is needed. Its validation checklist assigns each type a place:

- Core concepts go in SKILL.md.
- Detailed docs go in references/.
- Working code goes in examples/.
- Utilities go in scripts/.

A fifth check ties these together: SKILL.md must reference these resources. Claude Code loads the SKILL.md body when the skill triggers and loads references and examples when needed, so the pointers in SKILL.md tell Claude where the extra material lives.